# Worked example: the default mode of the agents-md plugin

Claude Code's built-in agents-md plugin runs by default with `instructionFiles` at `claude-md-or-agents-md`. Consider a project laid out like this, with Claude Code started in `repo/app`:

```
repo/AGENTS.md
repo/app/.claude/AGENTS.md
repo/app/api/AGENTS.md
```

**Step 1: does the project have instruction files of its own?** The question is settled by what the engine (Claude Code itself) loaded. No directory from the root down to `repo/app` holds a `CLAUDE.md`, `.claude/CLAUDE.md` or `CLAUDE.local.md`, so the answer is no. A personal `~/.claude/CLAUDE.md`, the organization's managed file, a `.claude/rules` file or an added directory's `CLAUDE.md` would not change that answer.

**Step 2: what loads?** The first two files lie on the path to the working directory, so they join the instruction files that the engine renders. The third is attached when a `Read` happens under `repo/app/api`, provided that no `CLAUDE.md` in that directory claims it. The engine's `claudeMdExcludes` setting, which covers user, project and local files, applies to these `AGENTS.md` files as well.

**Step 3: who sees them?** The plugin adds them as `project` files, so they take the position, framing, announcement and omission rules of any project instruction file. An agent that omits project instructions (Explore, Plan, or a custom agent with `omitClaudeMd`) keeps only `managed` files and does not receive them.

**A variation.** Suppose someone creates `repo/CLAUDE.local.md`. That single file lies on the path from the root to the working directory, so the whole project is left to the engine and the plugin stays out.